"Example Analytics for Claude" works as a label for an OAuth app on Claude Platform because the product comes first and "Claude" appears later. A label that opened with "Anthropic", "Claude", or something resembling them would break the rules, as would one with "official" beside either word. Customers see this text at approval time. It goes in the **Name** field when creating an app for Linked billing, which is in beta.